An infrastructure engineer at a music lesson marketplace has generated an encryption key and is drafting the order of steps for connecting it to Claude Platform. Two items belong ahead of the attach step for a customer-managed encryption key (CMEK). The Compliance API must be on, and Anthropic must have approved the organization for Access Transparency, the feature that records human views of covered content by Anthropic staff. If either is missing, Anthropic can refuse to attach the key. Organizations with Enterprise Frontier Safeguards or Enterprise Data Controls already hold the approval, since both include it. The marketplace has neither, so the engineer asks its Anthropic account representative. Receiving the approval doesn't switch Access Transparency on; it only clears one of the two conditions for attaching the key.